A quote-grounded compliance review is a numbered prompt for Claude that separates extraction from analysis. For a privacy policy checked against GDPR and CCPA, the steps read:

```text
1. Extract exact quotes from the policy that are most relevant to GDPR and CCPA compliance. If you can't find relevant quotes, state "No relevant quotes found."

2. Use the quotes to analyze the compliance of these policy sections, referencing the quotes by number. Only base your analysis on the extracted quotes.
```

Step one gathers evidence or reports its absence, and step two restricts the analysis to that evidence. The design reduces hallucinations, meaning incorrect or context-inconsistent text, but cannot rule them out.